Kwame, an analyst at a logistics company on Claude's Enterprise plan, is creating a workspace for a route study and meets extra fields that ask him for values. His finance department wants Claude spending attributed to the right cost code.

Those fields are project tags, which Enterprise organizations use to track spend by cost code. When an Enterprise organization requires tags, anyone creating a Claude project has to set a value for each required tag. Kwame fills them in after giving the project its name, description and visibility setting.

Tag names and values are visible to all users in the organization, so sensitive information should stay out of them. Kwame enters the plain cost code that finance gave him.